**Our collector delivered a backlog all at once. Will that look like a burst?**

*A day of Security posture attestation events landed in the SIEM within minutes. I'd hate to blame someone for our pipeline.*

Arrival timing doesn't create one in Anthropic's sample burst rule, which flags one person making many attestation changes in a short time. It counts Compliance API Activity Feed activities by `created_at`, so it measures the person's pace and not your ingestion's.

Storage time plays a different part. The rule counts over every activity you stored, but alerts only for a group that holds an activity stored since its last run. A late activity from your backlog can therefore join a real burst whose other activities you stored earlier.